An earlier conversation can color how Claude approaches an unrelated task. In Claude Code, after one feature is finished and a different one begins, leftover discussion in the context (Claude's working memory) may bias the new work. Summarizing with `/compact` does not solve this, since a memory of the old session remains. The rule of thumb at the start of a new feature is to empty the context completely, and the command that does so is `/clear`.